**The agent proxy and network access changes in running sessions**

The agent proxy carries requests that commands such as `curl` send from a Claude Code cloud session. When the network access of an Anthropic-hosted environment is changed, sessions that already exist follow the new setting for those proxied requests within about a minute. Should a request remain blocked after that time, start a new session. The one-minute figure doesn't cover requests that skip the agent proxy.